A `session.error` event that ends the turn because of a safety check by Anthropic is not treated as a stop in a Claude Managed Agents session with async tools (beta). Most stops leave the agent's scripts open. At this error, the server instead ends the scripts on the thread and closes their calls. Closing a call means that the server writes a result with `is_error` set to `true`, and a later answer has no effect on that call.